**`ANTHROPIC_BASE_URL` in Enterprise Admin Console organizations**

`ANTHROPIC_BASE_URL` can be set by an organization managed in Anthropic's Enterprise Admin Console. Claude Code 2.1.336 (December 3, 2026) changed what receives that organization-set value: managed hooks, managed MCP servers and credential helpers no longer got it. The release also added rows to `/status` for these organizations. They show the AWS profile the organization chose and how its sign-in relates to the user's own `ANTHROPIC_BASE_URL`.